`ComputerMouseMoveToolUseBlock` shows the shape shared by the mouse tool use blocks of the `computer` toolset in the Claude Messages API. A tool use block describes one tool call, and it has six fields. The `type` field defaults to `tool_use`, and `id` is a string that matches the pattern `^[a-zA-Z0-9_-]+$`. The type of `input` and the value of `name` depend on the tool.

```
ComputerMouseMoveToolUseBlock object
  type: "tool_use"
  id: string
  caller: ToolUseCaller
  input: ComputerMouseMoveInput
  name: "mouse_move"
  toolset_name: "computer"
```